Users of Hiro's Claude Code plugin send him vague reports that it "just fails." He wants a way to sort the failures and decide what his commands should do about each.

The `mcp-integration` skill in the plugin-dev plugin (anthropics/claude-plugins-official) divides error handling for MCP (Model Context Protocol) servers into three kinds.

**Connection failures** happen when the server is unavailable. The skill says to provide fallback behavior in commands, inform the user of the connection issue, and check the server URL and configuration.

**Tool call errors** are failed MCP operations. The skill says to validate inputs before calling tools, give clear error messages, and check rate limiting and quotas.

**Configuration errors** concern the setup itself. The skill says to test server connectivity during development, validate JSON syntax, and check required environment variables.